A data analyst has moved from a plant on Oracle NetSuite to one on Infor M3, both ERP systems. At her old job she flipped the minus signs on shipped quantities before adding them up. Now the shipped figures arrive without minus signs, while one planning list still shows them, and she needs the rule.

The Claude for Manufacturing plugin's ERP connector file lays out the contrast. NetSuite writes sales order and fulfilment lines as negative numbers. M3 writes order, delivery and receipt quantities as positive numbers. The single exception in M3 is the material plan, read with `MMS080MI_LstMtPlByItmWhs`, which signs demand negative. That explains the minus signs on her planning list. The file tells skills to record the M3 sign rule for each record type in the *Integrity checks* part of `join-keys.md`.